Translating a 400-page appliance manual takes many steps: open files, run a terminology check, fix the layout, repeat. A developer at a technical-translation agency wants Claude to carry the job through on its own while her app follows along.

Claude Managed Agents runs Claude as an autonomous agent, and using it follows a short cycle. She defines an agent for the translation work. She starts a session. Then her app exchanges events with the agent while it works.

Four core concepts are worth learning first: agents, environments, sessions, and events. The service supplies the API, the agent loop, and the storage for agents, sessions, and session history, while the agent's tools run commands and work on files in sandboxes, which are isolated workspaces. By default Anthropic hosts all of this. A self-hosted Managed Agents server has the same API, though some features exist only on the hosted service.